**Who writes the instruction? A lesson on promptable offerings built with Claude**

One way to understand promptable offerings on Claude Platform is to trace where the instruction that Claude acts on comes from. An offering is a product that a developer builds, and end customers are the people who use it. Classification depends on what those end customers can do.

Six products are typical of the promptable class: the coding assistant, the general-purpose assistant, the model gateway or resold API access, the agent or app builder, the open-ended drafting tool, and the video generator.

In two of these, customer authorship is explicit. Customers of a model gateway, or of resold API access, send prompts of their own, and Claude's responses are passed through to them. Customers of an agent or app builder write the instructions for their own agents and receive whatever those agents produce.

Authorship can also be indirect. Consider a document or podcast summarizer. When it summarizes whatever the customer links to and nothing else, it is non-promptable. When a customer can put instructions into the file or the episode and Claude follows them, it is promptable.

A narrow subject does not remove customer authorship either. The general-purpose assistant category, in which customers ask anything and get Claude's answers as written, includes assistants built for a single profession. Likewise, a domain or company-data assistant is promptable if customers ask in their own words and see Claude's answers as written, even when it covers one field or only their company's documents. An assistant for architects that works this way belongs in the promptable class despite its specialist audience.